WIF lets an automated job in a Claude Console organization use a short-lived token, not a stored key, when it calls the IP allowlist endpoints of the Claude Admin API (beta). The job's platform needs an identity provider for this. The result is fewer stored keys that reach the allowlist. Any keys that remain should be kept in a secrets manager and deleted when you stop using them. That cleanup covers Console Admin API keys created before you began using this API.